**`FORCE_AUTOUPDATE_PLUGINS` on a Claude Code self-hosted runner**

`FORCE_AUTOUPDATE_PLUGINS`, when set to `1`, lets plugin marketplaces auto-update on a Claude Code self-hosted runner even though the binary is pinned. It is unset by default and read from the environment only. The runner is the process that executes Claude Code cloud sessions on your own hosts. Self-hosted environments are in public beta on Team and Enterprise plans.